**How to ask sales questions in Claude with the Claap plugin**

The Claap plugin connects Claude to the calls, emails and deal records held in Claap. Claap's listing in the Claude marketplace describes four kinds of question that it can handle.

1. **To find out what happened on a call,** name the call and say what you need from it. Claap's example is "Summarise yesterday's demo with Contoso and list the next steps." Claude answers from the AI summary that Claap holds for the call rather than from the entire transcript.

2. **To learn what is being said across calls,** ask Claude to search them. The search covers every call and works either semantically, meaning by sense, or by keyword. The calls already carry labels for pain point, objection, feature request and competitor mention.

3. **To check the pipeline,** ask about deals, companies or contacts, which Claude can query together with their CRM fields. You can also have it pull a saved view. MEDDIC, SPICED and objection trackers are the examples Claap gives, and using one returns the answer in the shape your team already works in.

4. **To include written exchanges,** ask across email as well. Claap syncs emails, so the context for a deal is not limited to what people said out loud on calls.